# The life of a `page` cursor on the local session messages endpoint

In the Claude Compliance API, local sessions are sessions that run on users' machines, and their transcripts are read through `GET /v1/compliance/apps/sessions/local/{session_id}/messages`. One pass through the pages of a transcript is called a walk. A cursor on this endpoint goes through the following stages.

**Issue.** The first request of a walk carries no `page` parameter. Its response includes `next_page`, an opaque token that the client sends back, unchanged, as `page`.

**Binding.** The token belongs to the session and the `order` of the request that produced it. Presenting it with another session ID or another sort order yields a 400 `invalid_request_error`:

```text
The page parameter is not a valid cursor for this request.
```

The remedy is to return the unmodified `next_page` value to the endpoint and session that issued it, under the original `order`.

**Completion.** Session endpoints (local sessions, remote sessions and session messages) have no `has_more` field. A `next_page` of `null` marks the final page.

**Expiry.** Cursors lapse 24 hours after the walk began. The clock starts with the walk, so a token received late in a slow walk has less than a full day left. A lapsed cursor also produces a 400 `invalid_request_error`, with different text:

```text
The page cursor has expired. Restart the walk without a page parameter; results will reflect the current retention boundary.
```

Resending cannot revive it. The client removes `page` and starts over, and the fresh walk uses the retention boundary in force at that moment. Messages that passed out of the retention period since the first attempt are absent from the results.